A math tutoring app fixes the number of tokens Claude may spend reasoning before it answers, a figure the developer tuned by hand. He is moving the app to Claude Opus 4.6 on the Claude API and wonders whether to copy the same setup.

His setup is manual thinking: `type: "enabled"` together with `budget_tokens` in the `thinking` setting. On Claude Opus 4.6, manual thinking is deprecated. The recommended approach for that model is adaptive thinking, set in the request like this:

```json
"thinking": {"type": "adaptive"}
```

So the migration step is to replace the `enabled` type and its `budget_tokens` value with the adaptive setting. If he still wants a say in how deeply the tutor reasons, the effort parameter replaces `budget_tokens` for controlling thinking depth on new models, and it supports Claude Opus 4.6.